**Second week with Rust here. People keep telling me to "turn on the feature" for the Claude library. What do I actually type?**

They mean a Cargo feature, which is an optional part of a crate that you enable by name. For the Anthropic Rust SDK (crate name `anthropic`, in beta), the command follows one pattern:

```bash
cargo add anthropic --features <feature>
```

Swap `<feature>`, angle brackets included, for a real name. Four examples:

- `admin` adds the Admin API.
- `schemars` adds JSON schemas derived from your types, for structured outputs.
- `test-util` adds a mock client for tests.
- `native-tls` uses the system's TLS library in place of rustls.

To get the mock client, for instance, you would run `cargo add anthropic --features test-util`.